Three weeks before a Model Context Protocol (MCP) specification release, a contributor thinks of a cleaner design for one new feature and wants to get it in before publication.

It is too late for that release. SEP-3398, an MCP process proposal accepted 2026-10-14, starts hard freeze 1 month before release. From then on, any change to the frozen specification must be approved by a vote of the full Core Maintainer group. Only two kinds of change are eligible for that vote: those addressing critical security vulnerabilities, and those addressing correctness or interoperability defects serious enough to block the release. Added features and discretionary redesign do not qualify, and changes that fall outside the criteria must not be put to a vote at all. His redesign is discretionary, so it belongs in a later cycle.